Marcus wants to check on a long refactor from his tablet while the work runs on his home desktop. He is about to set up port forwarding on his router so the tablet can reach the machine.

With Claude Code Remote Control he doesn't need an open port. The local Claude Code session makes outbound HTTPS requests only and never opens inbound ports on his machine. When he starts Remote Control, for example with `claude remote-control`, it registers with the Anthropic API and polls for work. When he connects from claude.ai/code or the Claude mobile app, the server routes messages between that client and his local session over a streaming connection.

His desktop has to stay on and the `claude` process has to keep running. Remote Control requires a Pro, Max, Ultra, Team, or Enterprise plan, and API keys are not supported.